# Questions and answers: where TypeScript Agent SDK types need interpretation

Several exported types in the Claude Agent SDK for TypeScript say more, or less, than what arrives at runtime.

**`McpOutput` has a plain-object branch. Do MCP tools return objects?**
That branch is a by-product of schema generation. Tools named `mcp__<server>__<tool>` return a string or an array of content blocks, and which one depends on the MCP server.

**Is an `McpOutput` value always defined?**
No. It may be `undefined` at runtime, a case that the exported type does not express, so a manual check is needed.

**Where do `structuredContent` and resource links appear?**
For an MCP result that includes them, read `tool_use_result`. Its `content` member contains the same value that `McpOutput` describes.

**`ApiKeySource` lists nine strings. Must all of them be handled?**
This type describes the `apiKeySource` field of the `SDKSystemMessage` init message. Claude Code reports only `ANTHROPIC_API_KEY`, `apiKeyHelper`, `/login managed key` and `none`, which the type lists from Agent SDK v0.3.234 onward. The members `user`, `project`, `org`, `temporary` and `oauth` exist so that older code still compiles, and Claude Code doesn't report them.

**What does a missing `builtin` on a `SlashCommand` mean?**
`SlashCommand` describes an available command through `name`, `description`, `argumentHint` and the optional `aliases` and `builtin`. On Agent SDK v0.3.277 or later, `builtin: true` identifies Claude Code's own command, the one that typing `/name` runs. The field is absent when a user, project, plugin or MCP server defined the command. It is also absent on a bundled command that one of those sources replaces by name.